In Python, should the try block sit around my JSON handling after the stream ends, or somewhere earlier? My Claude tools stream their input eagerly.

Earlier, around the whole streaming block. When a tool sets `eager_input_streaming: true` and its input is JSON that the Claude Python SDK cannot parse at all, the SDK raises `ValueError` from the stream iterator, so a handler placed after the stream is too late:

```python
try:
    with client.messages.stream(...) as stream:
        message = stream.get_final_message()
except ValueError:
    ...  # re-issue the request, with a retry cap
```

The tool runners (beta) surface the same error from their iteration, so wrap the runner loop if you use one. Let typed API errors such as `RateLimitError` propagate. Much malformed input never raises, so schema validation remains necessary.